**Q: Do I need a Parallel account to use the Parallel Search plugin with Claude?**

Only for some features. The Parallel Search plugin in the Claude marketplace splits its features into two groups. Four work without a Parallel account, subject to usage limits: Search, Fetch, Decisions and fast image search. Three require sign-in: Research, advanced image search and monitoring. Image search therefore falls on both sides, with the fast version open to people without an account and the advanced version reserved for those signed in. Tool availability also varies by account and client, so what you see in your own setup may differ.